# Glossary: terms for reading stops and closes with async tools

These entries describe Claude Managed Agents (beta, header `managed-agents-2026-04-01`) in sessions with async tools, where the agent starts scripts and each script reaches files, the network, and credentials only through calls.

**Closed call.** A call that the server finished by writing an error result. The result has `is_error` set to `true`; Java and PHP name the field `isError`, and C# and Go name it `IsError`. A built-in tool call gets `agent.tool_result`, and an MCP tool call gets `agent.mcp_tool_result`.

**Ended script.** A script that the server terminated, closing its open calls with it. An interrupt from you is one cause. Others include the agent ending the script, the server being unable to resume it, the thread's open scripts passing their memory limit, a rule at the budget cap, an error that ends scripts, and a stop other than the budget that fails a workflow run's thread.

**`exhausted` error.** A `session.error` event whose `retry_status` has the type `exhausted`. The field is `retryStatus` in Java and PHP and `RetryStatus` in C# and Go. Some of these errors are stops, while others aren't stops and end the thread's scripts.

**Stop.** An interruption of the turn such as the budget, a refusal, `billing_error`, or the tool use limit. Most stops leave scripts open.

**Idle reason after a stop.** When no message arrives, the thread idles once every script has ended or needs an answer, except after an error that comes as a thread starts to run again. With no script open, the idle event carries the stop's own reason, for example `budget_reached` or `retries_exhausted`; a refusal can produce `end_turn`. With a call waiting on you, the reason is `requires_action`.